**`MCP tool "<tool>" on server "<server>" needs a person's approval, which a hook's call can't ask for`**

Claude Code prints this message when a hook calls a tool on an MCP server and that tool requires a person's approval. A call made by a hook has no way to request that approval, so the hook gave no verdict. The placeholders `<tool>` and `<server>` are filled with the names of the tool and its server. To recover, read the message and follow the fix that it contains.